`FileUploadParams.ExpiresInSeconds` accepts a whole number from 3,600 to 7,776,000 in the Anthropic C# SDK. The lower bound is 1 hour and the upper bound is 90 days, and the count starts at the upload to the Claude Files API. The value is fixed once the file is uploaded and can't be changed later. It is used with `client.Files` (SDK 12.41.0 or later, no beta header). A message that references the file after it expires fails, and expiry is not a guaranteed-deletion control.

```csharp
ExpiresInSeconds = 7776000, // 90 days, the maximum
```